**Where does `claude-lock.json` end up, and what's in it?**

*I ran `ant apply` from a subfolder and a lockfile appeared there. Expected?*

Yes. The first run of `ant apply` (`ant` CLI 1.30.0 or later) writes `claude-lock.json` into the directory you ran it from, which is why you should run it from the repository root. The file has an `origin` naming where the Claude API resources live, and a `resources` map keyed by file path:

```json
{
  "version": 1,
  "origin": {
    "base_url": "https://api.anthropic.com",
    "organization_id": "1b0c2a4d-6c1f-4f0e-9a57-2e8d1c3b4a5f",
    "workspace_id": "wrkspc_01JwQvzr7rXLA5AGx3HKfFUJ"
  },
  "resources": {
    "./agents/summarizer.md": {
      "kind": "agent",
      "id": "agent_011CYm1BLqPXpQRk5khsSXrs",
      "version": "1",
      "hash": "d23251c8d99b3613a64f3f8d87f5fad4",
      "stamp": "1"
    }
  }
}
```

Each entry records `kind`, `id`, `version`, `hash`, and `stamp` for the agent shown here.